The operations handbook for a bike-share rebalancing tool has one table row left blank: which company runs the machines where the Claude model executes, and who can reach them. The tool's developer hosts every other component on AWS and wants the row filled in accurately.

For Claude in Amazon Bedrock, which serves the Messages API on the `bedrock-mantle` endpoint, the entry reads "AWS-managed infrastructure." The offering runs with zero operator access, a term meaning that Anthropic personnel have no access to the inference infrastructure. As a result, an application, including a sensitive one, can be built entirely inside the AWS security boundary while still using the Messages API shape familiar from the Claude API.

The row should name the product precisely. Claude Platform on AWS is a different offering: it is operated by Anthropic and billed through AWS Marketplace.